**Okay, say I've got the Laravel Boost plugin set up. What do I actually type? Is there some special syntax to learn?**

You use Laravel Boost by asking Claude for help with Laravel-specific tasks, and the examples in the plugin's Claude marketplace listing are all ordinary sentences. There are four of them:

- "generate a migration for a posts table with title and content columns"
- "create an Eloquent model with relationships"
- "set up API routes for a resource controller"
- "run artisan commands to clear cache and optimize the application"

These prompts match the areas that the plugin covers: schema migrations, Eloquent, route management and Artisan commands. The first shows how specific a request can be, since it names both the table and its columns.